**I heard a finance customer rated Claude Fable 5 highly, but only for narrow finance knowledge, not reasoning. Right?**

That is mistaken, at least for the assessment published on Anthropic's Claude for financial services page. A customer quoted there called Claude Fable 5 "the strongest finance-first model we've tested, both on general finance and reasoning." So the praise covered both areas, general finance and reasoning, and the customer summed it up as "a notable step up." Keep in mind that the comparison is bounded by the set of models this customer had tested, and the judgment is the customer's own.